**Q: In the anthropics/commerce-agents shopping agent, I assumed a product family goes straight into the cart and the size or color gets sorted out later. True?**

That assumption is mistaken. The `gates.py` module of the `shopping_agent` package includes the options hold, under which a family is added to the cart as one of its variants. A family is a product record that has `options` and `variants`, as defined in `types.py`, so what enters the cart is a specific variant.

The options hold is one of four things in `gates.py`. The other three are cart provenance, quantity caps and the per-session write lock. The module is in `shopping-agent/core`, the code shared by the shopping agent's three runtime paths.